An agent that investigates server outages calls log-reading tools dozens of times per session, and the conversation swells toward its token limit. The developer wrote a function that deletes old log dumps from the history by hand, and is now about to write a second one for Claude's accumulated thinking blocks.

Context editing on Claude Platform covers both jobs. It provides strategies that manage conversation context automatically. The beta launch on September 29, 2025 supported clearing older tool results and tool calls when a conversation approaches token limits, which matches the first home-made function. On October 28, 2025, context editing was expanded with thinking block clearing, identified as `clear_thinking_20251015`, which manages thinking blocks automatically. The outage agent can use tool result clearing for stale logs and `clear_thinking_20251015` in place of the second function.